**When the recipient wants an actual spreadsheet**

A freelance translator has worked out her quarterly income with Claude, and her accountant wants it as a spreadsheet to open in Excel. She has started copying a table out of the chat cell by cell.

File creation in Claude removes that step. When the file format itself is what matters, such as a spreadsheet for Excel, a PDF to send on or a deck to open in PowerPoint, Claude creates the file. The translator names the format in her request: "Put this into a spreadsheet for Excel, one row per invoice."

Once the file exists, she can download it, open it in Google Drive, or open it in the app that owns it, which here is Excel. A PDF summary for a client can be requested in the same way.